**Q: My company has one organization in Claude Console and another on claude.ai. Can I reuse the same admin key and the same script for both?**

Not as is. The base URL carries over, because the Admin API is a single set of endpoints under `https://api.anthropic.com/v1/organizations/`. Two things differ between the organization types.

First, the credentials: Claude Console (Claude Platform) organizations and Claude Enterprise (claude.ai) organizations authenticate with different Admin API keys, so your script needs the right key for each organization.

Second, the coverage: each type has access to its own subset of the endpoints. Members and invites work for both. Groups are available only to Claude Enterprise, and workspaces are available only to Claude Console. Check each call in your script against the organization type it will run for.